**Q: I like writing the first few words of Claude's reply myself to steer the format. Will Claude Haiku 4.5 still reason first if I've set a thinking budget?**

No, the two don't combine. Supplying the opening of the assistant's response is called prefill. With extended thinking on the Claude API (thinking type `"enabled"` and a fixed `budget_tokens`), models such as Claude Haiku 4.5 think at the start of each assistant turn that you don't prefill. On models that accept prefill, a request with a prefilled response is served with thinking off, so you get an answer with no reasoning ahead of it. To get thinking at the start of the turn, leave the prefill out.